**Plugin usage per member, per RBAC group or per surface**

Organization-wide plugin totals can be split so that each member, each RBAC group or each product surface has its own rows. The split rows carry extra fields holding the chosen dimension's value, and they are paged with `next_page` just as unsplit results are. Valid dimensions are `user_id`, `rbac_group_id` and `product`; anything else returns 400, and the list is limited to 100 entries. The beta Claude API endpoint `GET /v1/organizations/analytics/plugins` does this through `group_by[]`:

```
group_by[]=product
```